An operations lead at a health plan, Devon is the admin of his company's Claude organization. He is drafting a checklist for switching on the healthcare settings and wants to know the steps, and whether he could try them for a week and then undo the change.

He can't undo it. In Claude's self-serve HIPAA flow, the HIPAA configuration can't be turned off once it is enabled, so a one-week trial with a rollback is not possible.

The flow has three parts, and an eligible admin completes all of them in one flow:

1. Review and accept the Business Associate Agreement (BAA).
2. Download the implementation guide.
3. Enable the HIPAA configuration.

The flow exists in both Claude Enterprise and the Claude Platform (API). Devon's checklist should also include checking the feature lists in the Help Center and the API docs, because not every feature is covered.